Follow a new bucket through the Claude Console in the Enterprise Frontier Safeguards beta, where an organization can use its own Amazon S3 or Google Cloud Storage bucket. Being selected for a workspace is what **Active** reflects. Before that, with no workspace using it, the bucket reads **Ready** if it has passed one particular step and **Needs setup** if it hasn't. The step that makes the difference is named **Test setup**.